Two colleagues run the same risk deep-dive on different features and notice that their documents open with different headings. One also wonders where the finished file is supposed to go.

Both answers live in the configuration file of Anthropic's product-legal plugin, from the claude-for-legal repository:

```
~/.claude/plugins/config/claude-for-legal/product-legal/CLAUDE.md
```

The feature-risk-assessment skill tells Claude to prepend the work-product header found in that file's `## Outputs` section. The header differs by user role, which is recorded under `## Who's using this`, so people in different roles can see different headers. For the location, the skill tells Claude to save the assessment wherever the file's Launch review process says review docs go. Anyone unsure about either point can open that file and read those parts.